The takedown skill (`/ip-legal:takedown`), part of the ip-legal plugin in Anthropic's claude-for-legal repository, works from a stated jurisdiction assumption: DMCA §512 is US federal law, and it runs against service providers that are subject to US jurisdiction. The skill instructs Claude to raise a flag whenever the service provider, the content or the infringer sits outside US jurisdiction. Its reasoning is that in such a case a US DMCA notice may be the wrong instrument, or it may have to be paired with a notice under the local regime.